**Passing results into a fresh session**

Passing results into a fresh session is the alternative to cross-host session resume in the Claude Agent SDK. The app captures what it needs from the first run, such as analysis output, decisions and file diffs, and holds those as its own application state. On the next host it starts a new session and includes that state in the prompt. This is often more robust than shipping transcript files from machine to machine.